At a nonprofit, two people share the job of connecting Slack to Claude. Lucas holds the Slack admin role, and Amara runs the setup on the Claude side. Lucas sent `@Claude connect` before lunch, copied the code into a note, and planned to pass it along that afternoon.

By then it would be useless. The pairing code that `@Claude connect` returns links the Slack workspace to the Claude organization, and it expires after 15 minutes. It should go to whoever runs Claude Tag setup in the console, which here is Amara. The workable plan is for Lucas to wait until Amara is at the setup screen, run `@Claude connect`, and send her the code immediately. If the window passes, he sends the command again and she pastes the fresh code right away.